# Troubleshooting: missing or short fields on agent proxy credential activities

These entries cover Claude Code agent proxy credential events returned by the Compliance API endpoint `GET /v1/compliance/activities`. A credential holds a secret that the agent proxy injects into requests from Claude Code sessions.

**`authorization_basis` is not there.** This object describes how the actor was authorized, and it is optional on all four credential activities (created, deleted, rotated and updated). A `ccr_agent_proxy_credential_created` event lacks it when the system initiated the operation or when the credential was created through a provisioning link. A `ccr_agent_proxy_credential_rotated` event lacks it when the system, not a user, started an automatic rotation.

**`via_account_assignment` is missing from a creation event's `authorization_basis`.** The event was recorded before direct channel-manager assignments existed. Read the absence as false. When the field is true, an owner or admin assigned the actor directly as a manager of the Slack channel (see `ccr_channel_manager_added`), and empty `granting_role_ids` plus false `via_full_manage` and `via_entitlement_leg` values are expected.

**The host list on a creation event looks incomplete.** `host_constraint` holds the host name patterns that the credential may be sent to, such as `api.example.com` or `*.example.com`, and it stops at 100 entries. Check `host_constraint_truncated`: true means that the list was capped and some configured patterns are left out.

**An update event shows no hosts.** On `ccr_agent_proxy_credential_updated`, `host_constraint` is populated only when the update changed the patterns, so a rename alone leaves it unpopulated. Look at `updated_fields`, which names the included settings as `display_name` or `host_constraint`. The event's `display_name` is the post-update name, and the same 100-entry cap and truncation flag apply.